**Anthropic's retail guide on the limits of technology alone**

Anthropic's Enterprise AI Transformation Guide for Retail states that technical solutions alone cannot drive AI transformation. In the guide's view, people, processes and workflows must evolve alongside the technology. The statement follows its list of retail stakeholders whose support is needed, a list that runs from executive leadership to frontline staff such as store associates and customer service representatives.